To require that all inference requests through an Anthropic workspace name one particular user profile, attach that profile to the workspace. From then on, the API turns away requests with no profile or with another one. The attachment is permanent: it cannot be swapped or removed, and deleting the profile is possible only once each workspace holding it has been archived. The workspace's key must match, with the same user profile on both or none on either. The public beta Anthropic Terraform provider exposes this as `user_profile_id` on `anthropic_beta_workspace`.